A front-end developer learning Claude Managed Agents wants to see the API used directly, without a chat library or a database hiding the details.

He can study the Managed Agents: Road Trip Planner quickstart in Anthropic's claude-quickstarts repository. It plans national-park road trips and is built directly on a Claude Managed Agents session, in Next.js, with no chat framework and no database.

One screen shows four API features:

- token-by-token streaming with `event_deltas` on the session event stream
- vault credentials injected at a specific request location, using `injection_location`
- a per-session model override with `agent_with_overrides`
- a `multiagent` coordinator that hands its draft to a reviewer agent in a session thread

Those four identifiers are the ones for him to look up in the project.